# Plugin versions, installation settings and shares in the Anthropic Rust SDK

The Anthropic Rust SDK places organization-level plugin management in its beta namespace. Methods for plugins, plugin marketplaces, academy enrollments, connectors, connector requests, connector request blocks and telemetry destinations are all reached through `client.beta().organization()`, and they call endpoints under `/v1/organizations/...`. Every method accepts one params struct. Awaiting the call produces the method's return type, which for a `list` method is `Page<T>`.

Three groups of methods hang off `client.beta().organization().plugins()`.

**Versions.** The `versions()` group works with the versions of one plugin. `create(VersionCreateParams)` sends `POST /v1/organizations/plugins/{plugin_id}/versions`, and `retrieve(VersionRetrieveParams)` sends `GET /v1/organizations/plugins/{plugin_id}/versions/{version}`. Each yields a `BetaPluginVersion`. `list(VersionListParams)` reads `GET /v1/organizations/plugins/{plugin_id}/versions` and yields `Page<BetaPluginVersion>`. The fourth method, `download(VersionDownloadParams)`, fetches the version's content from `GET /v1/organizations/plugins/{plugin_id}/versions/{version}/content` and yields a `ByteStream`.

**Installation settings.** The `installation_settings()` group addresses a single setting with a `{target}` path segment. `update(InstallationSettingUpdateParams)` sends `POST /v1/organizations/plugins/{plugin_id}/installation_settings/{target}` and yields `BetaPluginInstallationSetting`. `remove(InstallationSettingRemoveParams)` sends `DELETE` to that path and yields `BetaDeletedPluginInstallationSetting`. `list(InstallationSettingListParams)` omits the target, reads `GET /v1/organizations/plugins/{plugin_id}/installation_settings` and yields `Page<BetaPluginInstallationSetting>`.

**Shares.** The `shares()` group is the smallest, with one method. `list(ShareListParams)` calls `GET /v1/organizations/plugins/{plugin_id}/shares` and yields `Page<BetaPluginShare>`.

All three groups include `{plugin_id}` in every path, so each call concerns one plugin.